**What four Claude Tag API signals do and don't prove**

Several responses from the Claude Tag API look more conclusive than they are. The API manages Claude Tag settings for Slack channels and workspaces and is in beta (header `experimental-claude-tag-2026-10-21`) for Claude Enterprise organizations only.

| Signal | Tempting conclusion | Supported conclusion |
| --- | --- | --- |
| `200` from Set Up Slack Channel | The channel was just set up. | The channel is set up now, either newly or from before. |
| `404` | The channel or workspace doesn't exist. | It may exist but not be owned by your organization. |
| `null` setting from Get Slack Channel without `include_inherited` | The setting is off. | The response shows stored values, and inherited settings are `null`. |
| A later `updated_at` on a channel | A setting changed. | The channel is worth reading again. |

**The `200`.** Set Up Slack Channel needs Slack's own workspace and channel IDs. If Claude Tag already has a settings record for the channel, the request returns it, applies whatever settings were sent, and leaves the rest as they were.

**The `404`.** On a lookup by Slack ID, the error has two causes: the workspace isn't yours, or it is one of the Slack Enterprise Grid workspaces that aren't set up.

**The `null`.** A stored `enabled` value can't settle whether Claude is on. Read what applies in the channel for that answer.

**The timestamp.** Setting changes made through the API, in claude.ai, or in Slack move `updated_at`, and so can a change that no response shows. An unchanged value is imperfect evidence too, since a person's reply mode change on a channel shared across a Grid's workspaces might not move it.